**Is there an official course for using Claude through Amazon Bedrock? I'd rather follow something structured than piece it together from blog posts.**

Yes. Claude Academy, at academy.claude.com, offers a course called Claude with Amazon Bedrock. It opens with a course introduction that includes an overview of Claude models. The sections that follow are, in order:

1. Working with the API
2. Prompt evaluations
3. Prompt engineering
4. Tool use
5. Retrieval Augmented Generation
6. Features of Claude
7. Model Context Protocol
8. Agents

The sequence starts with making basic requests and moves through testing and writing prompts before it reaches tools, retrieval and agents. A final assessment quiz comes after the Agents section.